# Worked example: reviewing one module in orchestration mode

Suppose a developer runs Anthropic's Python orchestration mode example on the Claude API with `claude-opus-5-6` and asks for a review of a 300-line parser. A mid-conversation system message, which requires a supporting model and platform, has turned the mode on. The steps below follow the instructions in the description of the custom `Workflow` tool, and the payloads are illustrative.

**1. Scout.** The suggested default is hybrid, so the main agent first inspects the module inline to learn what needs review.

**2. Fan out.** `Workflow` runs independent subtasks as parallel agents and gathers what they return. Its one required input, `subtasks`, is an array of prompt strings:

```json
{
  "subtasks": [
    "Review error handling in parser.py.",
    "Check how parser.py treats empty and malformed input.",
    "Compare the tests with the public functions of parser.py."
  ]
}
```

Each prompt targets one concern instead of a range of lines. About ten subtasks is rarely exceeded for a focused review at this size, whereas auditing a large codebase can warrant more.

**3. Report.** A subagent finishes by calling the custom `report_findings` tool exactly once:

```json
{
  "summary": "Most errors are handled. One path hides a failure.",
  "findings": [
    {
      "claim": "A bare except discards decode errors.",
      "evidence": "parser.py, line 88",
      "severity": "medium"
    }
  ]
}
```

The `summary` is two or three sentences of synthesis. A `claim` is one sentence, `evidence` cites a file, line or command output, and `severity` is `high`, `medium`, `low` or `info`. All of these fields are required.

**4. Check.** Adversarial verification sends a second wave to test the claims against the code. A completeness critic is a single agent that hunts for omissions. A job that also needed fixes could use multiphase sequencing, with separate workflow calls to understand, design, implement and review, and results read between them.